**Getting compile-time checks on MCP tool results**

To have the TypeScript compiler verify that a Model Context Protocol (MCP) tool returns data matching its declared output schema, take the types from the zod schema itself. The example weather server for the TypeScript MCP SDK (2.0.0 or higher) does this for its forecast data:

```typescript
type Forecast = z.infer<typeof forecastOutputSchema>;
```

For one element of a nested list, it indexes into the derived type, first by the key and then by `[number]`:

```typescript
type Alert = z.infer<typeof alertsOutputSchema>["alerts"][number];
```

Here `forecastOutputSchema` and `alertsOutputSchema` are the zod output schemas of the two tools, and the helper that produces both types is `z.infer`.